# Briefing for reviewing attorneys: where hiring-review gets its law

**Subject.** The hiring-review skill in the employment-legal plugin of Anthropic's claude-for-legal repository reviews offer letters and restrictive covenants. This briefing explains how its citations are produced and labeled.

**No stored law.** Rules on covenant enforceability, pay transparency, salary-history limits and exemption criteria are not kept in the skill. Each is researched and cited per hire at review time. The skill regards offer letters as mostly boilerplate and locates its worth in the jurisdiction and restrictive-covenant checks.

**An illustration.** Before calling a role exempt, Claude is instructed to find the federal and state salary thresholds now in force and the duties tests that apply, cite primary sources and verify currency. The skill notes that several states index thresholds each year and several tier them by employer size.

**Thin results.** Under "No silent supplement", few or no results from the configured legal research tool mean Claude reports the findings and stops. It may not substitute web search or model knowledge without asking. The choices offered are a broader query, another research tool, a web search with tagged results, or flagging the item as unverified and stopping. A lawyer decides whether lower-confidence sources are acceptable.

**Reading the tags.** Every citation is to carry its origin:

| Tag | Origin |
|---|---|
| `[Westlaw]`, `[CourtListener]` or the MCP tool name | A legal research connector |
| `[web search — verify]` | Web search |
| `[model knowledge — verify]` | Recall from training data |
| `[user provided]` | Supplied by the user |

According to the skill, citations tagged `verify` carry higher fabrication risk and should be checked first. The tags are never to be stripped or collapsed.